**A 400 error from `minimum`, `maximum`, `minLength` or `maxLength`**

If a Messages API request fails with a 400 error and a tool marked `strict: true` has `minimum`, `maximum`, `minLength` or `maxLength` in its schema, those keywords are a cause. The remedy is to remove them, describe the allowed range or length in the field's description, and enforce it in validation code such as a Pydantic `@field_validator` function in Python. The underlying rule, current as of October 2026, is that strict tool use, which makes Claude's tool input match the schema, does not accept bounds.